**I know how Kubernetes handles deprecations. Does MCP work the same way?**

There is an important difference. Kubernetes sorts features into alpha, beta and GA tiers and gives less mature features shorter deprecation windows. MCP's SEP-2596 (the Specification Feature Lifecycle and Deprecation Policy, created 2026-04-17) instead sets the same twelve-month floor for all Active features. The SEP drew this contrast itself, using JSON-RPC batching as its example. Batching arrived in revision `2025-03-26` and was removed in `2025-06-18`, one release later, with no deprecation period. According to SEP-2596, Kubernetes-style tiers would have permitted that kind of reversal without a year-long deprecation. Whether MCP should add an Experimental tier was left for a follow-up SEP.